The `cold-start-interview` skill of the corporate-legal plugin, in Anthropic's claude-for-legal GitHub repository, tells Claude to show a preamble of 3-4 short lines before it asks anything else. The preamble says the plugin is for people who support M&A deals, board and corporate governance, public company compliance and entity management. It sends anyone outside those areas to `/legal-builder-hub:related-skills-surfacer`. It then offers a choice between quick and full setup, and Claude is to wait for that pick before showing anything more.